`allowManagedReadPathsOnly` combines with `denyRead` and `allowRead` under `sandbox.filesystem` in Claude Code's `managed-settings.json`. The example below does three things: it limits what sandboxed commands can read in the home directory, it re-opens `~/work`, and it ignores `allowRead` entries from other settings files. The Boolean key is valid only in managed settings.

```json
{
  "sandbox": {
    "filesystem": {
      "denyRead": ["~/"],
      "allowRead": ["~/work"],
      "allowManagedReadPathsOnly": true
    }
  }
}
```